A design manager, Lena, told Claude to stay out of her team's Slack channel unless someone tags it. An hour later Claude answered an untagged follow-up in a thread about icon sizes, and she suspects the change didn't take effect.

The change worked as designed. In Claude Tag, the **How Claude participates** setting controls when Claude replies to a channel's messages, and Lena's channel is now on **Only when @-mentioned**. With that option Claude waits for a person to @-mention it in the channel. The exception is a thread Claude is already part of, where it can reply with no mention at all. Claude had joined the icon thread earlier, so the follow-up reached it. To quiet that thread as well, Lena writes in it:

```text
@Claude only respond when I @-mention you
```